**Q: If a turn is refused and a different model takes over and rewrites the refused part, do I pay only for the version I end up using?**

You pay for both. In Resumable Messages, a beta feature of the Claude API, another model can take over a refused turn. If that model starts the refused text again, the output of both models is billed: what the first model produced and what the second model writes.

This is consistent with the rule that no output counts toward `output_tokens` twice. Each model's output is counted once, but there are two models' outputs to pay for. Model pricing lists the rates of each model, so check both when you estimate what a fallback after a refusal costs.